A farm-supply forecasting dashboard paints each helper agent green when busy and red when broken. The trouble is that some helpers turn red, then carry on a moment later, and the developer has been guessing activity from gaps between log lines.

Claude Managed Agents (beta) reports these states on the session stream of a multiagent session, where every agent has its own thread (a separate event stream with its own history). Two events cover this case, and both carry `session_thread_id` and `agent_name`:

- `session.thread_status_running`: the thread started activity.
- `session.thread_status_rescheduled`: the thread is rescheduling after a retryable error.

The dashboard should match each event to a row through `session_thread_id`, turn the row green on the first event and show a "retrying" state on the second. A reschedule follows an error that can be retried, so it should not be painted as a final failure.